Copying reorganized notes back into the old store one entry at a time is how a plant-care app's developer planned to roll out his agent's cleaned-up memory. No copying is needed. In Claude Managed Agents, a dream (a research-preview job that consolidates a memory store using past sessions) writes its result to a separate store, and a new session can use that store directly. Once the dream's status is `completed`, pick the `memory_store` entry from `outputs` and pass its ID in the session's `resources`. In Python:

```python
output_store_id = next(
    output.memory_store_id for output in dream.outputs if output.type == "memory_store"
)

session = client.beta.sessions.create(
    agent=agent_id,
    environment_id=environment_id,
    resources=[
        {"type": "memory_store", "memory_store_id": output_store_id},
    ],
)
```

Here `dream` is the freshly retrieved dream, while `agent_id` and `environment_id` identify the existing agent and its environment.